"Delegate the timing" is Anthropic's term, in its guide to Claude Fable 5 in Claude Cowork, for handing over the scheduling of repeated work. The user describes the outcome, and Claude sets up the schedule and turns it into a recurring task. Anthropic's sample request is "I want to start every Monday knowing what changed in the pipeline and what needs a decision." Claude can also save a procedure as a skill (a stored method it can reuse) and put it on a schedule, working through the tools the user has already connected.